**`read_page`, `find` and element references**

`read_page` and `find` are the members of Claude's browser use tool (`browser_toolset_20260801`) whose output supplies element references, one tag per element:

```text
link "Getting started" [ref_2]
textbox "Search docs" [ref_3]
```

A reference returns as a ref target on a click, `hover`, `scroll_to`, `form_input` or `file_upload` call, or as the `ref` parameter of `read_page` to read a subtree. Your executor assigns the tags, stores what each one points to (an accessibility-node ID, a stored selector or equivalent), and acts on that node when the reference comes back.